The bar-prep-questions skill in Anthropic's claude-for-legal law-student plugin opens each session with a confirmation step. Claude confirms the subject, the number of questions, and the format: MBE (the multiple-choice Multistate Bar Examination style), essay, or mixed. One more question is conditional. If the student's jurisdiction has a state-specific component and the subject is one where rules diverge, namely Evidence, PR (professional responsibility), Civ Pro or Criminal, Claude asks whether to run UBE/majority rule, state-specific rule, or mixed.